**Will our OpenTelemetry collector start receiving developers' prompts from Claude Code in the terminal? We only set it up for Claude Desktop.**

It can. If you filled in **OTLP endpoint** on the **Telemetry & updates** page of the Enterprise Admin Console (under **Organization settings > Desktop 3P**), the terminals of developers who sign in to your organization from Claude Code also send OpenTelemetry data to that collector. The data includes whatever you selected under **Content capture**, such as prompts and responses. If a computer's managed settings (the Claude Code settings that you deploy to that computer) name a different collector, that other collector stops getting the data. Claude Code doesn't ask developers before it starts sending, so tell them yourself.